# Worked example: the latest tool calls in a chat, with full arguments

A developer wants to see which tools the assistant called most recently in chat `claude_chat_abc123`, along with the complete arguments. The Claude Compliance API's Get chat messages endpoint provides this.

```
GET /v1/compliance/apps/chats/claude_chat_abc123/messages?order=desc&tool_use_input_max_chars=-1&tool_result_max_chars=500
anthropic-version: <version>
x-api-key: <your key>
```

The request carries the `anthropic-version` header and the optional `x-api-key` header. It sets `order=desc` for newest-first results, since the default, `asc`, would put the oldest messages at the top.

Both character limits default to 10000. Setting `tool_use_input_max_chars` to -1 disables the cap on JSON-encoded input per `tool_use` block, subject to any server-side maximum the endpoint enforces. The developer only wants a preview of outputs, so `tool_result_max_chars=500` shortens each tool-result text item beyond 500 characters and sets `truncated` on the affected block.

To narrow the time window, the developer can add the `created_at` or `updated_at` query object. Each takes `gt` (after), `gte` (at or after), `lt` (before) and `lte` (at or before), written as RFC 3339 date-times such as `2026-11-01T00:00:00Z`.

An illustrative `tool_use` block in the response looks like this:

```json
{
  "type": "tool_use",
  "id": "toolu_01AbC...",
  "name": "lookup_order",
  "input": "{\"order\": \"1042\"}",
  "integration_name": null,
  "mcp_server_url": "https://mcp.example.com/tools",
  "truncated": false
}
```

`input` is a string that contains JSON, not a nested object, so it needs decoding before its keys can be read. `integration_name` names the integration that provides the tool when one applies. `mcp_server_url` is the MCP server's base URL, reduced to scheme, host and path.